The address support@anthropic.com accepts additional questions about Claude API pricing. A developer who has reviewed the published rates and billing rules and still has something unresolved can email it. Enterprise pricing options, such as volume discounts and custom terms, have a different contact: those discussions go to sales@anthropic.com.